Oskar's Model Context Protocol (MCP) server for a design studio exposes a very long list of tools. He would like clients to learn about them gradually, only when a task calls for them, and he has drafted a proposal. Since it concerns tools, he plans to send it to the MCP Core Primitives Working Group.

That is the wrong address. His idea is progressive discovery, the roadmap item about clients learning a server's tools and resources as they need them. It is explicitly out of scope for the Core Primitives Working Group and is handled by the Progressive Disclosure WG. The mix-up is understandable, because both efforts sit in the same MCP roadmap priority area, Improved Primitives. Oskar should take his draft to the Progressive Disclosure WG. Core Primitives would be the right venue for proposals on the shape, stability or audience of tool results.